An organization on Claude Platform on AWS can stand in for an organization on the Claude API as the place to create user profiles, the records whose IDs attribute requests to end customers. The option is open for two platforms: Amazon Bedrock and Claude Models on Google Cloud (Google managed). It comes with a drawback, since user profiles on Claude Platform on AWS don't always report restrictions or bans.